In Anthropic's Python tutorial for an async tool loop on the Claude Messages API, `end_running_calls()` is the cleanup function. Async tools are tools whose work continues in the background after a first running result. The function sits in a `finally` block, so a failed request or an error during a wait can't skip it:

```python
try:
    run_loop()
finally:
    end_running_calls()
```

It adds to `messages` any final results that the loop never sent. It also stops the work behind each call that is still running and closes that call with a `failed` result.